Computer use is a Claude Platform capability for building agents that operate software they can see. The agent receives a screenshot and then clicks, types, and scrolls the way someone at the keyboard would. Because it acts on what appears on screen, Anthropic says, it can work in applications that were never built for automation. Anthropic announced computer use as generally available alongside the Skills API and the Files API.